**Write self-contained instructions for recurring work in Claude**

An instruction like "do the usual report" gives a recurring job too little to go on, while "compile last week's figures from the sales spreadsheet in Google Drive into a formatted summary" spells out the work. The fuller version matters for scheduled tasks in Claude because each run begins fresh. Whatever details the task depends on belong in its instructions, the prompt that describes what the task does. This applies on any paid Claude plan where you schedule tasks: Pro, Max, Ultra, Team, or Enterprise.